Late on a Friday, Osei, the only developer at a travel agency, needs to remove a leftover prototype memory store from Amazon Bedrock. He doesn't want to write a program for a one-time job; a single terminal command would do.

The Claude API's beta Delete a Memory Store endpoint on Amazon Bedrock can be called with curl:

```bash
curl https://bedrock.$AWS_REGION.amazonaws.com/anthropic/v1/memory_stores/$MEMORY_STORE_ID \
    -X DELETE \
    -H 'anthropic-version: 2026-10-21' \
    -H 'anthropic-beta: managed-agents-2026-04-01' \
    --aws-sigv4 "aws:amz:$AWS_REGION:bedrock" \
    --user "$AWS_ACCESS_KEY_ID:$AWS_SECRET_ACCESS_KEY" \
    -H "x-amz-security-token: $AWS_SESSION_TOKEN"
```

Osei sets five environment variables beforehand: `AWS_REGION`, `MEMORY_STORE_ID` (the store's `memstore_...` ID), `AWS_ACCESS_KEY_ID`, `AWS_SECRET_ACCESS_KEY` and `AWS_SESSION_TOKEN`. He prints `MEMORY_STORE_ID` to double-check it before pressing Enter, because this command deletes the store irreversibly and no other store can take its ID afterwards.